An outage on your server can silently cost you Claude Managed Agents (beta) webhook events. When the last attempt for an event fails, Anthropic discards it without holding it in a queue or telling you it was lost. If each transition matters, list or fetch the resource through the API to reconcile, since webhooks don't serve as a durable log. The retry policy allows up to three attempts per endpoint and event, using jittered exponential backoff of 5 to 120 seconds, and never retries a response that auto-disables the endpoint.